# Lesson: one key, two headers, and who decides between them

An API key reaches the Claude API inside an HTTP header, and the API accepts it in either of two: `X-Api-Key: <key>` or `Authorization: Bearer <key>`. The second form is called a bearer token. A hand-written request can keep the first form on API version `2026-10-21`:

```bash
curl https://api.anthropic.com/v1/messages \
  -H "x-api-key: $ANTHROPIC_API_KEY" \
  -H "anthropic-version: 2026-10-21" \
  -H "content-type: application/json" \
  -d '{
    "model": "claude-opus-5-6",
    "max_tokens": 1024,
    "messages": [{"role": "user", "content": "Hello, Claude"}]
  }'
```

With an SDK or the `ant` CLI, the client makes the choice. Earlier releases chose `X-Api-Key`, and the releases for `2026-10-21` choose `Authorization`.

The CLI lets you watch this happen. Version 2.0.0 of `ant` sends a bearer token whether the key comes from `ANTHROPIC_API_KEY` or is piped to `--api-key-stdin`. Add `--debug` and the request log contains `Authorization: Bearer <REDACTED>`. The older log had `X-Api-Key: <REDACTED>` in that place, so the header name differs while the key stays hidden.

Since the API takes both forms, the work lies with whatever else touches the header. A proxy or gateway is a server that relays requests on their way to the API. If one reads or sets `X-Api-Key`, either change it to use `Authorization` or have the client send the key in `X-Api-Key` itself. For `ant`, that applies when `--base-url` or `ANTHROPIC_BASE_URL` points at such a server.

Your own program is the other place to look. Middleware, log filters and test stubs written to read `X-Api-Key` have to be changed, because the key has left that header.